Content briefs, campaign recommendations and executive reports are the three deliverables that one Claude marketplace plugin says its data can feed. Benchmarking for them runs along any of three lines: channel, product line or audience. The plugin making this claim in its listing is Bluefish, which brings Bluefish brand data directly into Claude for AI marketing decisions.